A customer's statement that signing will come only after a legal review is no evidence that a deal has advanced. For that reason the stage "Proposal Sent" stays untouched in Anthropic's invented Acme scenario, and the final report tells the user it "was flagged as consistent with reality — no change needed." Holding the stage as flag-only is one of the points demonstrated by the HubSpot cleanup example for crm-autopilot, a skill in the Small Business plugin.